**The limits of fallback on the Claude API**

Fallback sends a declined request to another model. Its trigger is narrow: a safety classifier's decline, which arrives as a 200 response with `stop_reason: "refusal"`. An application on a model such as `claude-fable-5-2` should know where that mechanism ends.

The first boundary is the kind of decline. When Claude declines in its own words, the response is a 200 with ordinary text, and nothing falls back. A rejection by input or copyright validation is a 400 error. Rate limits, overload, and server errors return 429, 529, or 500. None of these errors triggers fallback.

A second boundary lies within classifier refusals. Server-side fallback skips any refusal whose category is excluded, so even a response with `stop_reason: "refusal"` may go unretried.

Compaction forms a third. The call that summarizes a conversation is subject to safeguards, and a declined summary gets no fallback. The response has `stop_reason: "refusal"` and no summary, which means the original messages must be kept. With threshold compaction, a `compaction` block still appears, but its `content` is `null`.

Batches are the fourth, because they don't accept `fallbacks` at all. If a `server-side-fallback` beta is in use, batch creation is rejected with a 400 error that identifies the request. If not, that one request returns as an errored result.

Some fields in `stop_details` are conditional as well. `recommended_model` appears only on requests that set `fallbacks`, and it is a hint: the request might not be valid for that model. The fields `fallback_credit_token` and `fallback_has_prefill_claim` depend on one of the fallback credit betas.